At an engineering consultancy on a Claude Enterprise plan, the controller books every expense against an internal cost code: one for the bridge project, another for the rail project. For Claude Code she currently takes spend per person and guesses how each developer's month was split between the two.

Project tags are the feature for her situation. Enterprise plans that are eligible can use project tags to track spend by cost code, which gives her a view organized around the codes she books against. The per-user and per-model view she relies on today comes from the spend report in org analytics.

Eligibility is the condition to check first, because the option is limited to eligible Enterprise plans. The Claude Help Center article "Track spend by cost code with project tags" is where she goes for the details.